**Survival analysis with the Owkin connector**

The Owkin connector lets Claude assess the prognostic value of H&E based markers, using Owkin's Pathology Explorer agent. Researchers test clinical hypotheses by running survival analysis on cohorts, with patients split according to features such as specific cell densities or spatial scores. An example prompt is: "Is the density of plasmocytes associated with overall survival in bladder carcinoma?" The integration is for Research Use Only.